**Where to watch for a server-ended MCP subscription**

To notice that a server has ended an event subscription, an MCP client looks in the place that matches its delivery mode under the Events extension (SEP-3415, created 2026-10-05). A polling client finds out only on its next `events/poll` call, which fails with a JSON-RPC error. A webhook receiver gets a signed POST at its callback URL with the body `{"type":"terminated",...}`. A client holding a push stream open receives a notification named `notifications/events/terminated`:

```json
{"jsonrpc":"2.0","method":"notifications/events/terminated","params":{"error":{"code":-32024,"message":"Forbidden","data":{"reason":"Access revoked"}},"_meta":{"io.modelcontextprotocol/subscriptionId":1}}}
```